**Briefing: The Eleven Tools of the Snyk Security Plugin**

*Subject.* Snyk Security is a Claude marketplace plugin that, according to its listing, helps users find and fix security issues in their applications by using the capabilities of the Snyk platform. The listing names eleven tools, and every name begins with the prefix `snyk_`.

*Scanning and bill-of-materials tools.* Six of the eleven fall into this group. Five end in `_scan`: `snyk_code_scan`, `snyk_sca_scan`, `snyk_iac_scan`, `snyk_container_scan` and `snyk_sbom_scan`. The sixth is `snyk_aibom`. Several of these names contain abbreviations. SCA stands for Software Composition Analysis, and IaC stands for Infrastructure as Code. SBOM and AIBOM mean Software Bill of Materials and AI Bill of Materials, and the listing says that the plugin's SBOM/AIBOM capability generates and tests both kinds.

*Other tools.* The remaining five are `snyk_version`, `snyk_auth`, `snyk_logout`, `snyk_trust` and `snyk_send_feedback`.

*Full list, in the order the listing gives:*

```
snyk_version
snyk_auth
snyk_logout
snyk_trust
snyk_code_scan
snyk_sca_scan
snyk_iac_scan
snyk_container_scan
snyk_sbom_scan
snyk_aibom
snyk_send_feedback
```

*Reading the order.* Four of the non-scanning tools open the list, the six scanning and bill-of-materials tools follow as a block, and `snyk_send_feedback` comes last. Five plus six gives the total of eleven.